Months after an acquisition, a general counsel worries that the period for relying on the seller's promises will lapse before anyone checks whether the company has a claim to bring. She wants the date to appear in something she reads regularly.

The status report from the integration-management skill in Anthropic's claude-for-legal corporate-legal plugin includes it. When she runs the skill with `--report`, the last section lists upcoming milestones and deadlines, among them the rep survival expiry, meaning the date on which the survival period for the purchase agreement's representations and warranties ends. The template reads:

```
KEY DATES COMING UP
  [date] — [milestone / deadline]
  [date] — Rep survival expires — confirm no pending indemnification claims
```

The entry pairs the expiry date with a prompt to confirm that no indemnification claims are pending.